"I didn't mention my state — does the security-deposit rule change by jurisdiction?" shows a follow-up prompt aimed at missing context. A prompt that probes a reasoning step looks like "Walk me through why you prioritized webinars over content — what assumptions does that rest on?", while one directed at a fact or figure reads "How do these CPL estimates compare to benchmarks in my specific vertical?" All three are the sample prompts in discernment-nudge, the skill in Anthropic's anthropics/skills repository that has Claude add such questions after substantive answers.